Admin API keys and tokens are the credentials that let a program manage a Claude organization. They cover both kinds of organization: a Claude Console organization, which is for building with the Claude API, and a Claude Enterprise organization, which is for using Claude apps such as claude.ai. They differ in purpose from Developer API keys, which call Claude in one workspace or several within a Claude Console organization.